**Timeline: how a session's start date affects project listings**

For a project in the new projects experience, what the Compliance API remote session list (`GET /v1/compliance/apps/sessions/remote`, Claude Enterprise only) returns depends partly on when each session started. The project's conversation and each thread run as one or more sessions marked `claude_projects`, with `claude_project_id` set to the project, `user` set to its owner and `agent_id` `null`.

**Before November 13, 2026.** Sessions from this period can be missing, whether or not you pass `project_ids[]`.

**Before coverage began for your organization.** Sessions that started before the Compliance API covered these projects for your organization don't appear in an unfiltered listing. Pass `project_ids[]` to list them.

**On or after November 24, 2026.** Runs of the project's scheduled tasks that have their own session can be returned by the filter if they started from this date on.

**Rules with no date attached.**

- The filter returns scheduled task runs that take place inside the project conversation or a thread.
- An unfiltered listing leaves out runs of the project's Claude Code scheduled tasks that have a session of their own.
- Most sessions that moved in from a classic project are returned by the filter.
- Moved sessions and own-session task runs retain their `product_surface`, such as `cowork_remote`. A Claude Code scheduled task run has `null`.
- A thread running on a user's machine can show up a second time through the local session endpoints, with nothing linking the two records.
- Aside from those on-machine threads, a session that one of the project's sessions starts for a user is outside both the filter's results and the project's `chats_count`.

A session that started on November 20, 2026 as an own-session task run falls before the November 24 date, so don't count on the filter to return it.